**Q: I'm getting `Structured content from tool ... does not match its output schema`. Did Claude send bad arguments, or is my Rust client buggy?**

Look at the server's result. In the Rust client from the Model Context Protocol (MCP) "Build an MCP client" tutorial, this error means that what the MCP server returned does not satisfy its own `outputSchema`, the schema a tool declares for its structured results. The client validates structured results against that schema after executing a tool.

Two messages share this cause:

```text
Tool ... declares an output schema but returned no structured content
Structured content from tool ... does not match its output schema
```

The first appears when the tool declared a schema yet returned no structured content at all. The second, which is yours, appears when structured content came back but doesn't fit the declared schema.